Every quarter, the operator of a bike-rental app swaps out the secret that encrypts her agents' stored data. The backup she now has to restore was taken in March, and the swap happened in April. She wonders which value the server should get.

In self-hosted Claude Managed Agents, a server that starts on a restored database needs both encryption keys if the key was rotated after the backup. Both go in the server's Secret or `.env` before the old server starts:

- `CMA_STORE__CREDENTIALS_ENCRYPTION_KEY` holds the newest key, which is her April key.
- `CMA_STORE__CREDENTIALS_ENCRYPTION_KEYS_RETIRING` holds the key that the server had when the backup was taken, which is her March key.

The older key therefore goes in the retiring setting and does not replace the newest one. The two-key setup applies only when a rotation happened between the backup and the restore.